**Q: When can I trust an AI model to keep track of what I've given it?**

Check three conditions. Claude Academy's AI Capabilities and Limitations course says a model's working memory is in its capability zone when your material fits comfortably in the context window, the session is current, and you are supplying relevant context. The context window is the fixed-size workspace that holds everything the model can attend to. For example, pasting a short style guide and a short draft into the conversation you are having right now meets all three conditions. Very long documents or conversations, expecting continuity across sessions, and burying critical information in the middle of long input move you into the limitation zone instead.